**Claude 4.6 and later: earlier thinking blocks stay in context**

Claude 4.6 and later models, including Claude Sonnet 4.6 and Claude Opus 4.6, keep thinking blocks from earlier in a conversation in the context, and the Claude API bills those blocks as input. Claude Haiku 4.5 handles them differently and strips them. This default deserves a check when a migration from extended thinking (`budget_tokens`) to adaptive thinking changes the model as well as the thinking settings.